**Q: I've used a few earnings tools before. Quartr's Claude plugin only has archived call transcripts, right?**

No, the coverage Quartr describes is wider than archived transcripts. According to Quartr's listing in the Claude marketplace, it gives access to both live and historical earnings calls. Its transcripts come with speaker identification. The listing also names slide presentations, filings, reports and event summaries. All of this material comes from public companies, and Quartr puts its geographic reach at 65+ markets. The tool list reflects the live side as well, since it includes a tool named `read_live_transcript` next to document tools such as `read_document`.